# Decision Guide: Does This Company Belong in the Peer Set?

The comps-analysis skill in Anthropic's financial-services GitHub repository lists nine red flags for a comparable company analysis ("comps"), in three groups. They can be checked as three questions about a candidate peer.

**Is the data sound?** The skill names three data quality issues:
- Time periods are inconsistent, with quarterly and annual figures mixed.
- Data is missing and no explanation is given.
- Data sources differ significantly, meaning more than 10% variance.

**Does the valuation make sense?** Three warning signs concern multiples and margins:
- A company with negative EBITDA (earnings before interest, taxes, depreciation and amortization) is being valued on EBITDA multiples. The skill's remedy is to use revenue multiples instead.
- The P/E (price-to-earnings) ratio exceeds 100x and there is no hypergrowth story behind it.
- Margins don't make sense for the industry.

**Is the company actually comparable?** The final three flags concern the makeup of the peer group:
- Fiscal year ends differ, which causes timing problems.
- Pure-play companies, which concentrate on one line of business, are mixed with conglomerates.
- Materially different business models have been labeled as "comps".

**What if the answer is still unclear?** The skill gives a default for uncertain cases: "When in doubt, exclude the company." Its stated reasoning favors a small, clean peer group over a larger, doubtful one: "Better to have 3 perfect comps than 6 questionable ones." An analyst holding six candidates, three of them questionable, would therefore keep the three solid peers and drop the rest.